**Who appears in `/v1/compliance/organizations/{org_uuid}/users`**

`GET /v1/compliance/organizations/{org_uuid}/users`, the Claude Compliance API's List organization users endpoint, includes a person only while they are an active member of that organization. Removal drops them from the list immediately. Their past activity is not lost with the listing: the Activity Feed keeps it queryable for the full retention window, indexed under the same `user_...` ID.